A rival that is hiring for a new product line or a new market is showing something about its strategic priorities. For that reason, job postings count as hiring signals of a competitor's direction in the guidance Anthropic's Marketing plugin gives Claude for competitor research. The claim comes from the plugin's competitive-brief skill, which lists job postings as an optional research area.